**The boundary arm of the triage-agent test**

The boundary arm, in Anthropic's August 24, 2026 triage-agent test on Claude Sonnet 5 with the 5-minute cache, started at low effort. It switched to the default effort and added one tool together on the first request after the first compaction, at $0.75 USD per session. The same changes at requests 12 and 17 cost $0.95 USD. A no-change arm at default effort cost $0.81 USD; the boundary arm's lower total reflects its low-effort requests and second compactions in two no-change sessions rather than caching.